Suppose you want only the sessions that run the `reviewer` agent and are also waiting on you. In Claude Code agent view, typing `s:blocked a:reviewer` in the bottom input gives that intersection, because space-separated filters must all match. The first one has to be `a:` (agent), `s:` (state), `n:` (name or first prompt, v2.1.287 or later), or `o:` (result). During filtering, a matching row is already selected for `Enter` to open, and groups you had collapsed open up to reveal matches. They fold back when you empty the input, which ends the filter. Agent view is a research preview.